**Q: The Claude Approvals check has a status I don't recognize, and I have no idea who set the rules in this repo. How do I work out both?**

For a title you don't recognize, open the summary of the **Claude Approvals** check on your pull request. The summary gives the cause and the next step.

The rules live in the policy file, `.claude/approvals.yml`, which determines who has to approve a pull request. To find who maintains it, see who last changed that file on the repository's default branch. That's the person to ask when, for example, a policy rule holds your pull request or no rule applies to a file that you changed.